**`system` prompts and user `text` blocks: the wrong place for outside content**

`system` prompts and plain user `text` blocks should not hold material that a Claude API application pulls in from sources it doesn't control, such as webpages, inbound email, user uploads or third-party APIs. Anyone able to influence that material might plant instructions that try to redirect Claude, an attack called indirect prompt injection. Treat such content as untrusted and pass it to Claude within `tool_result` blocks, the blocks that return a tool's output.